A subtitle-cleanup script for a video studio only fixes punctuation, so its developer tries to switch Claude's reasoning off. After the model is set to Claude Opus 5.6, every call comes back as an HTTP 400. Capping the reasoning at a small token count fails the same way.

Both attempts use settings that the model refuses. In the Claude API, Claude Opus 5.5, Claude Opus 5.6 and Claude Sonnet 5.6 accept adaptive thinking and nothing else: a `thinking` parameter with `disabled` returns a 400, and so does one with `budget_tokens`. The fix is to send the adaptive form, or to drop `thinking` altogether, which also yields adaptive thinking on Opus 5+ and Sonnet 5+. With the Anthropic Python SDK:

```python
with client.messages.stream(
    model="claude-opus-5-6",
    max_tokens=64000,
    thinking={"type": "adaptive"},
    messages=[{"role": "user", "content": "Fix the punctuation in these subtitles: ..."}]
) as stream:
    for text in stream.text_stream:
        print(text, end="", flush=True)
```